**Q: We run a lot of Claude Managed Agents, and I'd like to know which individual run burned the most tokens. I figured I'd have to log and add it all up myself. Is that right?**

You don't have to. The Claude API's beta analytics endpoint, `GET /v1/organizations/analytics/usage`, can break usage out per session. Put `session_id` in `group_by[]`, and `group.session_id` identifies the Claude Managed Agents session that incurred each row's usage. Without that grouping the field isn't populated. Usage outside a managed session has a null `session_id`. The default `order_by` is `total_tokens`, which is the metric you want to rank on.

```bash
curl -G https://api.anthropic.com/v1/organizations/analytics/usage \
    -H 'anthropic-version: 2026-10-21' \
    -H 'anthropic-beta: analytics-usage-cost-2026-08-24' \
    -H "Authorization: Bearer $ANTHROPIC_API_KEY" \
    -d 'starting_at=2026-09-01T00:00:00Z' \
    -d 'group_by[]=session_id'
```

Use an API key with the `read:analytics` scope or an Admin API key.